An hour figure labelled `fusion_default` and placed at rung 4 signals that plant cutting data was missing, so the CAM path ran on library feeds. A label showing the feature path alone signals that Fusion Manufacturing (CAM) was unavailable. And an hours ladder that begins at rung 3, with tabs named as missing, means there were no routings or actuals to draw on. Each of these markings comes from the degradation rules of the rfq-to-quote skill in the Claude for Manufacturing plugin.